Tomás administers Slack for a logistics company with several workspaces. Management asked him to get Claude into Slack, starting with only the dispatch and finance workspaces.

His job is to install the Claude app in Slack, which a Slack admin does in three steps:

1. Open the Claude app's listing in the Slack App Marketplace.
2. Select **Add to Slack**, then review and approve the app for the organization.
3. Choose where to deploy it: org-wide or to specific workspaces.

Tomás picks specific workspaces and chooses the two that he was asked for. Getting Claude to answer in those workspaces takes a further step, setting up Claude Tag, which is available on Team and Enterprise plans. The installed app is also the prerequisite for the Slack connector, which lets Claude in claude.ai search Slack on those same plans.